**Q: Our shared `.env` file lists every Anthropic credential variable, and we leave the unused ones blank so that people can see what exists. Any downside?**

Yes. The Anthropic SDK picks a credential by going through a precedence chain, an ordered list of sources in which the first to yield a credential wins. A variable holding an empty string can still occupy its slot in that chain, so blanking is not a dependable off switch.

A line like this one is the risk:

```bash
ANTHROPIC_AUTH_TOKEN=""
```

That variable sits second in the chain, above `ANTHROPIC_PROFILE` and the Workload Identity Federation variables. Delete such lines from the file so that the variable is never set. In a shell where it is already exported, run `unset ANTHROPIC_AUTH_TOKEN`.